The Compliance API has a beta endpoint that lets Enterprise organizations delete Claude Tag sessions one at a time. For a single session that was started in Slack, the organization sends the endpoint a DELETE request containing that session's ID. The deletion stops any work still running in the session and can't be undone. Anthropic announced the endpoint's use for this purpose on December 4, 2026.